**The `mcpServers` key**

`mcpServers` is the key in Claude for Desktop's configuration file, `claude_desktop_config.json`, under which Model Context Protocol (MCP) servers are added. Claude for Desktop shows its MCP UI elements only if at least one server is properly configured. This example for macOS or Linux lists a single server, the tutorial's C# weather server:

```json
{
  "mcpServers": {
    "weather": {
      "command": "dotnet",
      "args": ["run", "--project", "/ABSOLUTE/PATH/TO/PROJECT", "--no-build"]
    }
  }
}
```